For a skill to be known to the agent from the beginning of a Claude Managed Agents (beta) session, its location in the mounted GitHub repository matters. A top-level `skills` folder with no `.claude` parent is passed over. Skills under a path like `packages/web/.claude/skills` go unannounced when the session opens, although they can turn up later once the agent reads files within `packages/web`. The one directory that the session-start scan covers is `.claude/skills` at the root of the repository.